A workflow step that fetches GitHub's OIDC token and the script that calls the Claude API need an agreed location for that token. In Workload Identity Federation (WIF) on GitHub Actions, the location is a file such as `/tmp/gha-jwt`. The step writes the JWT there; a credential-free Anthropic SDK client swaps it for an access token on the first request and goes back to the same path whenever it refreshes. Both sides find the path in `ANTHROPIC_IDENTITY_TOKEN_FILE`, which the fetch step uses as its output target:

```yaml
- name: Fetch GitHub OIDC token
  run: |
    curl -sS -H "Authorization: Bearer $ACTIONS_ID_TOKEN_REQUEST_TOKEN" \
      "$ACTIONS_ID_TOKEN_REQUEST_URL&audience=https://api.anthropic.com" \
      | jq -r .value > "$ANTHROPIC_IDENTITY_TOKEN_FILE"
```